**Questions and answers: how long does it last in Claude Code?**

*Does a choice in `/model` outlive the session?* As of Claude Code 2.1.153 (May 28, 2026), it did. The pick was stored as the default for new sessions, as in the IDE. Pressing `s` in the picker limited the switch to the current session. That key replaced the `d` action, and a customized `modelPicker:setAsDefault` binding needed renaming to `modelPicker:thisSessionOnly` in keybindings.json.

*How long did a fallback model stay in use?* For the remainder of the session. Version 2.1.152 (May 27, 2026) switched to the model configured with `--fallback-model` when the primary model was not found, where previously every request had failed.

*How long did `disallowed-tools` remove tools?* While the skill was active. Version 2.1.152 allowed this frontmatter field in skills and in slash commands.

*Did a half-written reply survive `/bg`?* From 2.1.153, yes. Running `/bg` in the middle of a response carried that response on in the background session instead of dropping it.

*Did an idle background session stay alive?* A pinned one did. Version 2.1.147 (May 21, 2026) kept sessions pinned with `Ctrl+T` in `claude agents` alive when idle and restarted them in place for Claude Code updates. When memory ran short, non-pinned sessions were shed first and pinned ones only afterwards.

*Did macOS permissions survive an upgrade?* For background agents they did, starting with 2.1.153, which also listed those agents as "Claude Code" in Privacy & Security.